Tomás prepares a per-job cost report for an agency's clients. His script takes the total for each agent session and then adds the cost of every call the agent made to a stronger model, and the results look higher than he expected.

He is counting those calls twice. In Claude Managed Agents (beta header `managed-agents-2026-04-01`), an advisor is a more capable model that the working agent consults mid-turn, and each consultation runs as its own thread. Advisor tokens are billed in addition to the primary thread's tokens. They are also already counted in the session-level `usage` aggregate, which carries its own `list_cost`, the cost at public list prices. The session total therefore includes the advisor cost. Tomás should report the session's `list_cost` as the total and show the advisor threads' `list_cost` values as a share of that total, without adding them again.